A product engineer launching a moulded housing is drawn to the supplier with the lowest piece price. That supplier also charges once for a tool, and another low bidder has a minimum order larger than the quantity he needs.

The supplier-quote-request skill in the Claude for Manufacturing plugin surfaces both problems in its bid comparison. Wherever any bid carries tooling, the table gains a First-order total column: the extended price (unit price × break quantity) plus one-time tooling, labelled "includes one-time tooling". A bid that is cheaper per piece and dearer once its tooling is counted is the finding that the separate tooling line exists to show.

An MOQ, or minimum order quantity, that is above the break quantity is flagged on that supplier's row, because the price does not buy that quantity.